A legal operations manager wants to improve one of the open plugins her team uses. Before she changes anything, she looks for a long rulebook on tone, formatting and wording. In Anthropic's GitHub repository anthropics/claude-for-legal, the document she finds is `CONTRIBUTING.md`, titled "Contributing to Claude for Legal," and it is deliberately brief. It describes itself as notes for anyone writing or editing a plugin in the repository, and it says to keep it short: "the design principles that matter most for the quality of the output, not a style guide." What she gets from it is a one-time step before a first pull request, one central design principle about how skill files relate to shared guardrails, a few concrete rules that follow from that principle, and brief workflow notes on versions and validators.